At a warehouse operator, six agents share one login. When a stock record gets overwritten overnight, the on-call engineer cannot tell which of them did it.

Anthropic's "Zero Trust for AI Agents" guide says that without a distinct identity, correlating logs during an incident becomes guesswork. Every agent instance, it says, needs a unique, cryptographically rooted identifier that persists across its actions. With such identifiers, the engineer could filter audit logs by agent, reconstruct action sequences and attribute outcomes to specific instances.

The shared login is a second problem. The guide marks it as very important that each agent have its own access credentials as well as a unique ID. Splitting work across multiple agents while giving them all the same credentials fails to compartmentalize the risk. The fix at the warehouse is six identifiers and six separate sets of credentials.